**Who keeps a help request sent from claude.ai?**

Suppose a member of an organization that configures Claude Desktop with the Enterprise Admin Console writes to Anthropic for help on claude.ai. Two parties keep that exchange: Anthropic and the support vendor Anthropic uses. What they keep may show who wrote (name, email address, account ID, role) along with organization details like its name and plan. The same holds whether the writer is an administrator or an ordinary user. This category of stored data is the messages sent to Anthropic support.